### Which cloud provider do I need an account with to fine-tune Claude?

*Procurement is setting up vendor accounts this week, and I'd like to request the right one.*

Request AWS. Fine-tuning, which retrains Claude on a custom dataset such as legal documents paired with corrected summaries, is currently available only through Amazon Bedrock. No other platform offers it at present, so a plan that depends on fine-tuning also depends on Bedrock access. AWS published a launch blog with additional details, and it is the place to read before you commit to the project: https://aws.amazon.com/blogs/machine-learning/fine-tune-anthropics-claude-3-haiku-in-amazon-bedrock-to-boost-model-accuracy-and-quality/